**Common mistake: expecting Anthropic to run the bash tool**

Because Anthropic publishes the schema for tools like bash and the text editor, and trains Claude on it, a developer might assume that Anthropic also executes them. It doesn't. In the Claude API, your application runs each of those calls and returns the `tool_result`, and the same holds for the memory, computer use, and browser use tools. Tools with this arrangement are known as Anthropic-schema client tools.